When several Slack channels should have identical access, or a new connector should reach just a few channels from the beginning, Claude Tag lets an admin group the access under one name. The group can hold connectors (Claude's own credentials for tools), repositories, domain entries, plugins, and instructions, and Claude picks all of it up in each place where the group applies. Claude Tag calls this named set a bundle.